Lifecycle rules are not the same for a Zoom Contact Center app and a web embed, so an iOS developer should first settle which channel is the target and which integration mode is in use. When a mobile SDK is involved, listener registration order and the native service lifecycle need verifying too. This guidance opens the Contact Center iOS 5-Minute Preflight Runbook, a checklist in the partner-built Zoom plugin in Anthropic's anthropics/knowledge-work-plugins repository, as step 1.